An organization can define some environment variables for Claude Code in an MDM policy and others in `managed-settings.json`, and both sets take effect on v2.1.223 or later. Where the two define the same variable, the MDM value is used because that source has higher priority; remote settings would outrank both. A small number of variables are handled by separate rules. This variable-by-variable combination across admin sources is how Claude Code treats the managed `env` block.